Imagine adding a new custom tool to an agent's declaration and forgetting to register its implementation with the self-hosted sandbox worker. The worker handles only its registered tools, so unless some other worker or client serves this one, nothing replies to the call. Claude Managed Agents (beta) then keeps the session paused for as long as no result is posted. The stop reason reported in this state is `requires_action`.